**Does a running result need a message of its own?** I assumed that with async tools I send the "still running" answer first, by itself, and follow up with results for the quick calls from the same Claude response.

Keep them together. On the Messages API, one response's tool calls are answered in one message, and async tools don't change that. Say Claude calls `start_build`, `read_config` and `list_branches` in a single response. Your next message holds three `tool_result` blocks: one with `status: "running"` for the build, and ordinary final results for the other two.

Only the build's outcome comes later, as a second `tool_result` block for that call. This requires a supporting model (Claude Opus 4.8 or newer) and the wait tool, `wait_20261101`, declared in `tools`.